`mcp__<category>__<tool_name>` is the naming convention for tools listed in `TOOL_CATALOG`, the Python dict that registers tool categories in Anthropic's agent-sdk-workshop library of Agent SDK tools. The three parts are separated by double underscores. The `<category>` part is the dict key under which the tool is listed in `TOOL_CATALOG`, and `<tool_name>` is the tool's name.

```python
"mcp__knowledge__search_knowledge_base"
"mcp__knowledge__read_document"
"mcp__notifications__send_slack_message"
```